Release day is close for a spreadsheet-formula explainer, and the pull request that swaps its fixed reasoning budget for an effort level passes every unit test. The developer still has no evidence that users of the Claude Sonnet 4.6 feature will get answers as good or as fast as before.

The change is a migration from extended thinking (`thinking.type` of `"enabled"` with `budget_tokens`) to adaptive thinking (`"adaptive"` with `output_config.effort`), and it should be tested before traffic moves. The method is to run a sample of real requests through the new Claude API settings and compare three things with the earlier results:

- answer quality
- latency
- `usage.output_tokens_details.thinking_tokens`

The same run can reveal truncation. Responses that end with a `stop_reason` of `max_tokens` call for a higher `max_tokens` or a lower effort level. The first request after the switch will miss the prompt cache.